**Where in the verdict do I list the `tool_use` IDs I want rejected?**

Nowhere, because Inference hooks has no per-call verdict. When Claude produces tool calls, Anthropic sends your AI security server (a Claude Enterprise feature) one tool call frame listing them, and your single allow or deny applies to the entire frame. If it lists a harmless search alongside a call you object to, you either let both through or stop both.

Frames can still be separate from each other. Code that Claude runs in the code execution tool can make tool calls of its own, and Anthropic sends those in their own tool call frames before they run. Each of those frames gets its own verdict.